**Slack messages to Claude and Enterprise network controls**

Messages that people send to Claude in Slack through Claude Tag fall outside two controls that an Enterprise plan admin might assume apply to them. An admin who has turned those controls on should not count on them to govern such Slack messages. The two controls in question are the Claude organization's IP allowlist and its tenant restrictions, both offered on the Enterprise plan.